**Q: What states can an MCP task be in? I'm building a status badge for my client UI.**

The MCP Tasks extension, which lets a server return a durable task handle for long-running requests, defines five statuses:

- `working`: the operation is in progress.
- `input_required`: the server needs client input before it can continue. The requests are listed in `inputRequests`.
- `completed`: the operation finished, and the `result` field holds the final output.
- `failed`: a JSON-RPC error occurred during execution, and the `error` field has the details.
- `cancelled`: the operation was cancelled.

Your badge should not switch to `cancelled` the moment the user asks to stop. Cancellation is not always honored, so display the status that the server actually reports.